Tomás leads a software team whose coding sessions keep pulling answers from one outdated documentation site. He wants that site blocked and the rest of the web left alone. Claude Desktop on third-party (3P) accepts single-site entries in `disabledBuiltinTools` that stop Web Fetch, the tool that retrieves a URL, from opening one site in Code sessions:

```json
["WebFetch(domain:example.com)", "WebFetch(domain:*.example.com)"]
```

Both entries are needed, because the first doesn't cover subdomains such as `www.example.com`. In Claude Desktop 20.24353.0 or later, the entry also applies to Web Fetch in the Claude tab.

The block is narrow. It doesn't apply to Web Search, and it doesn't apply to the shell commands of a task, so those two routes are unaffected by what Tomás adds here.